Someone who has to sign an agreement often wants to know which clauses could cause trouble later, what wording would protect them, and what the legal language means for their business. That kind of read-through, normally associated with a legal team, is a task that Claude can take on. Its understanding of contract terms and their business implications lets it point out risky provisions, propose protective changes, and put the consequences into plain English so that the person can negotiate with confidence.